Reaching a claude.ai plan's 5-hour usage limit in the middle of a Claude Code task doesn't always halt Claude at once. For eligible users, Claude can continue for a short while to get to a stopping point, and a line beginning `Usage limit reached · wrapping up` shows beneath the prompt. This extra work is counted against the weekly limit. Once it is over, your options are waiting for the reset or running `/usage-credits`. The brief extension is called the wrap-up allowance.